**The approval page had no organization to pick**

*A customer trying to link through Claude Platform OAuth linked billing (beta) says there was nothing to choose, so they clicked the button back to our app and we got `access_denied`. Why would the list be empty?*

There are four situations where the approval page has no organization to offer:

- The person holds neither the Admin nor the Billing role in any Claude organization.
- Your app is live, and the sole organization they have is the one that owns the app.
- Their only organizations are of a kind that can't link.
- The user profile you sent is linked to an organization they can't approve for. This case might surface as `user_profile_already_linked` instead.

Start by asking which account they signed in with and what their role is.